One test of Ingrid's database plugin for Claude Code dropped sharply overnight. Before she rewrites the plugin, she wants to know whether Claude gave a bad answer or the run simply ended early.

The JSON result of `claude plugin eval` (Claude Code v2.1.269 or later) records this for each with-plugin run in `cases[].arms.with[].error`. The field is `null`, or it says why the run ended abnormally, for example `timed out after 300s`.

```python
import json

result = json.load(open("results.json"))
for case in result["cases"]:
    for run in case["arms"]["with"]:
        if run["error"] is not None:
            print(case["name"], run["error"])
```

An error doesn't always mean a zero, because some of these runs are still graded on what they produced. A run that ended on an API error is different: it scores 0 without grading. A `null` error doesn't clear a run either, since a run that a mock aborted keeps `error` at `null`.